Priya builds a desktop AI application and keeps a hand-edited spreadsheet of Model Context Protocol (MCP) servers that she found on forums. The sheet goes stale every week, and she wants one central place to look.

The official MCP Registry, hosted at https://registry.modelcontextprotocol.io/, is meant for this. It is intended as a centralized repository of MCP servers developed by community members, so that AI applications can reach them easily.

Priya has to plan around one condition: the MCP Registry is currently in preview. Breaking changes or data resets may happen before general availability, so her application should not assume that today's data or behavior will stay fixed. When she runs into a problem, the place to report it is the GitHub issue tracker at https://github.com/modelcontextprotocol/registry/issues.